**My gateway says a required header is absent, but I set `ANTHROPIC_CUSTOM_HEADERS`. How do I verify?**

Run the same `ant` command with `--debug`. The CLI prints the headers that it really sends to stderr, including custom headers and any automatic beta header:

```bash
ANTHROPIC_CUSTOM_HEADERS="X-Team: docs
X-Environment: staging" ant --debug models list
```

If your header is missing from the trace, check these conditions:

- The variable needs the latest version of `ant`.
- Each header is written as `Name: value`, one per line.
- On Claude Models on Google Cloud (Anthropic managed), the CLI ignores the variable, so custom headers are unavailable.
- With `--profile`, `Authorization` and `X-Api-Key` lines in the variable are ignored unless you pipe a key or token to the command.